Most students never meet a problem type that shows up only as a challenge add-on, so a required structural case of a math standard cannot be left to a bonus or optional extension. Mentioning it in the plan's SWBAT, Discuss notes, teacher moves or anticipated challenges is not enough either, because coverage takes a numbered problem put before students. Emphasis on the hardest case also gives no license to drop the baseline one: all-hard and all-easy sets fail alike. Claude receives these coverage rules from `references/math.md` in the `k12-lesson-plan-creation` skill for Claude for Teachers.